# How to Retire Beta Headers for Files, Skills, and Computer Use on the Claude API

The Files API, Agent Skills, and computer use all left beta on the Claude API on August 19, 2026. Removing the old beta usage takes a different amount of effort for each, so work from easiest to hardest.

**Step 1: Confirm where the Skills header is sent.** Agent Skills and the Skills API at `/v1/skills` no longer need `skills-2025-10-02`. The same goes for Messages API requests that load Skills through the `container` parameter. Nothing forces an immediate change, since requests carrying the header continue to work unchanged.

**Step 2: Drop the Files header from Messages calls.** A Messages API request that references an uploaded file works without `files-api-2025-04-14`.

**Step 3: Update Files parsing before changing `/v1/files` calls.** On these endpoints the header selects the response format. With it, you keep receiving the previous format, and without it, you get the current one. Prepare your code for what the current format provides:

- file expiration, requested with `expires_in_seconds` at upload and reported as `expires_at` on file objects
- pagination through `page` and `next_page` when listing files
- an `ids[]` filter on the list call

Remove the header once the parsing is ready.

**Step 4: Plan computer use as a migration.** Computer use, which lets Claude operate a desktop, left beta as a new toolset named `computer_toolset_20260801`. It takes no beta header, but deleting a header is not the whole job, because the request shape and tool handling differ from `computer_20251124`. Expect several actions in one turn (batch actions), `zoom` enabled by default, and per-member settings in `configs`. Earlier beta versions remain available while you make the change.